The `Get*` and `List*` wildcards, found in the `AnthropicReadOnlyAccess`, `AnthropicInferenceAccess`, and `AnthropicLimitedAccess` managed IAM policies for Claude Platform on AWS, grant read access to all content in every workspace. That content includes file contents, skill contents, batch results, session conversation history, and memory store contents. For example, `GetFile` matches `Get*` and authorizes downloading a file's bytes along with its metadata.